**Q: Claude Code refused my worktree path with `it contains the protected checkout`. My habit with bad worktrees is to delete the directory and start again. Fine here?**

Don't delete it. This ending means the refused directory is a parent of your main checkout. It could be your home directory, for example, so removing it would take your project along with it.

The fix is to change the worktree path so the worktree doesn't contain the checkout. Look at where the path came from. If a `WorktreeCreate` hook (your custom worktree creation command) supplies it, change the path that the hook returns. If Claude was switching with the `EnterWorktree` tool, change that tool's target.